**The FHIR Developer agent skill: an overview**

The FHIR Developer agent skill is an agent skill for Claude Code. Its purpose is to help Claude Code connect healthcare systems faster and with fewer errors, which improves the interoperability of medical data, that is, the ability of separate systems to exchange it.

The skill does this by supplying specialized knowledge of HL7 FHIR R4, a standard for healthcare data exchange. With the skill installed, Claude Code has knowledge of several parts of that standard.

One part is resource structures, which describe how FHIR resources are laid out. A closely related part is the set of cardinality rules. In this context, cardinality answers a practical question about the fields of a resource: which of them are required and which are optional.

A further part concerns coding systems. The FHIR Developer agent skill covers three of them by name:

- LOINC
- SNOMED CT
- RxNorm

Structures and cardinality rules deal with the shape of a resource, while the coding systems deal with the coded values that healthcare data uses. A developer who asks Claude Code for help with FHIR R4 data can draw on both kinds of knowledge through the same skill.